**Surely the API would throw an error if stored thinking were unusable? Our support tool loads saved Claude Haiku 5.5 conversations from a shared store and sends them through whichever account is handy. Every call succeeds.**

Success proves nothing here. A Claude Haiku 5.5 thinking block works only in the account that produced it or in a linked account. If a different account sends it to the Messages API, the block is dropped before it reaches the model, and the call completes without that reasoning and without an error. A service that serves several customers from one conversation store is a typical case. Record which account produced each conversation, and replay each one through that account instead of picking any available one.